Since his agency moved Claude for PowerPoint onto its Vertex AI project, presentation designer Ravi has noticed that the little pictograms on his slides arrive as assembled circles and rectangles. He also can't speak his requests aloud anymore.

Both changes come from the connection path. Through a third-party platform (Amazon Bedrock, Vertex AI, Microsoft Foundry or an LLM gateway), the Claude Office add-ins lack three features that a Claude account sign-in offers: working across apps, dictation, and icon search in PowerPoint. Without icon search, Claude builds icons from shapes. The same limits apply to members of an organization that manages the add-in from the Enterprise Admin Console.

If Ravi's team needs one of the missing features, the next step is to talk to the agency's Claude admin about which sign-in path fits the organization.